While debugging late at night, a support-tooling developer stares at an agent trace and can't separate the script Claude wrote from the lookups that the script triggered. In Programmatic Tool Calling (PTC) on the Claude API, where Claude's code calls tools inside the code execution environment, the block type, ID prefix and caller tell them apart.

The Claude Cookbook's Python traces of November 24, 2025, from `claude-sonnet-4-6`, show the pattern. Code that Claude wrote appeared as a Server Tool Use block with an ID prefixed `srvtoolu_`, such as `srvtoolu_015GTpFmCbd2JPAQLAioB4Qb`, and caller "direct". Tool calls made by that code appeared as Tool Use blocks with IDs prefixed `toolu_`, such as `toolu_01EaaJ3SikeniibPsEdAqXo8` for `get_custom_budget`, and caller "code execution environment". To see the logic, she reads the `srvtoolu_` block. To see which tools ran and with what input, she reads the `toolu_` blocks.